**Questions and answers about Subtext, a Claude marketplace plugin**

*Which Claude marketplace plugin is used to review Subtext session recordings?*
The plugin is itself named Subtext. Reviewing Subtext session recordings is the first of the two uses that its marketplace listing gives.

*Does the Subtext plugin do anything besides recording review?*
Yes. According to its listing, it is also used to manage privacy rules. The full description reads "Review Subtext session recordings and manage privacy rules", which puts both tasks in a single plugin.

*Has Anthropic verified Subtext?*
The marketplace page marks the plugin as "Anthropic verified".

*Where can the listing be found?*
It is on claude.com, at claude.com/marketplace/plugins/subtext. The path places Subtext under the plugins part of the Claude marketplace.

*Does the page point to the plugin's source?*
It does. A "Plugin source" entry on the Subtext page offers a "View source" link.

*How can someone tell that they have found the right listing?*
Three details identify it: the name Subtext, the "Anthropic verified" label, and a description that pairs managing privacy rules with reviewing Subtext session recordings.